Priya, an observability engineer at a logistics firm, built a dashboard that groups Office add-in activity by employee email. Every row comes back blank, although traces are arriving normally. Her company reaches Claude through Amazon Bedrock.

The blank rows are expected. Office agents can send audit telemetry to a custom OpenTelemetry (OTEL) collector as spans, the timed records that make up a trace. In a direct provider deployment (Amazon Bedrock, Google Vertex AI, or a gateway), the add-in authenticates against the organization's own model provider rather than Claude.ai, so it has no Claude.ai user identity. The spans therefore carry neither `user.email` nor `user.account_uuid`.

Priya should stop grouping on those two attributes. She can filter on `session.id` instead and match each session to a person through Entra sign-in events, gateway access logs, or her bootstrap endpoint's request log.